**Our tools go down now and then. I'd guess one unreachable connector means the Enterprise Search digest aborts completely?**

It is not supposed to. The digest skill in Anthropic's Enterprise Search plugin says, "Do not let one failed source prevent the digest from being generated." Claude is told to produce the best digest possible from the sources that are available. When a connected tool fails or is unreachable, the skill has Claude add a note that names it and lists the sources that were included:

```
Note: Could not reach [source name] for this digest.
The following sources were included: [list of successful sources].
```